In a trivia game's host bot, Claude asks for a player's score through a tool, and the developer replies with a plain chat sentence: "The function said 42." Nothing in that sentence ties the number to the request that Claude made.

The Claude API has a dedicated shape for this. A tool's output goes back in a `tool_result` block, and that block's `tool_use_id` must match the `id` of the `tool_use` block, the content block in which Claude requested the call.

In Python, with `block` as the `tool_use` block from `response.content` and `messages` as the conversation so far:

```python
result = {"player": "Ana", "score": 42}

messages.append({"role": "assistant", "content": response.content})
messages.append({"role": "user", "content": [{
    "type": "tool_result",
    "tool_use_id": block.id,
    "content": json.dumps(result),
}]})
```

The assistant's content is appended first, then the result in a user message. The next `client.messages.create()` call sends both.